**Q: Image limits for Claude on Amazon Bedrock? Count, file size, dimensions.**

Claude Academy's "Claude with Amazon Bedrock" course gives three limits:

- **Count:** up to 20 images in a single request
- **Size:** a maximum image size of 3.75MB
- **Dimensions:** a maximum height or width of 8000px

The count is the easiest one to misread. Those 20 images are totaled across all messages in the request, not per message. If a request contains earlier user messages holding 15 images between them, the newest message has room for only 5 more. Check all three limits before sending, because a file under 3.75MB can still be too wide or too tall.